**Decision Guide: How Vanta Chose a Model for Compliance Remediation**

Vanta, a trust management platform, uses Claude on the Claude Platform to generate compliance remediation instructions. These are code-based fixes for security issues that customers once had to research and implement by hand. Vanta's Claude customer case study describes the considerations behind that choice, which can be framed as three questions.

**What is being decided?** Vanta picks AI models with what it calls an “eval driven framework”. The aim is to find the best solution for a specific customer problem. In this case the problem was producing remediation instructions for failed compliance tests.

**Which model does best on that problem?** Under the framework, Vanta runs extensive tests with golden datasets, the reference data against which candidate models are evaluated. Iccha Sethi, Vanta's VP of Engineering, gave the result: “We ran eval tests and comparisons of Claude versus other models, and it outperformed them by approximately 15% for the test remediation use case focused on generating Terraform outputs.” The figure comes from Vanta's own evaluations and applies to that one use case. The quotation does not name the Claude version or the other models tested. This advantage in code generation led Vanta to select Claude.

**How long does the change take?** Implementation speed was another critical factor for Vanta. Sethi said that switching was easy and that the whole process, from evaluation and testing to implementation, took less than a week. The case study summarizes the effect as an implementation timeframe reduced from weeks to just a few days.